An escalation coordinator reads a research summary about an intermittent sync failure and has two questions left: what is still unproven, and what should he do now?

The research brief that Claude produces under the customer-research skill, part of Anthropic's customer-support plugin, ends with two headings for these questions:

```
### Gaps & Unknowns
- [What couldn't be confirmed]
- [What might need verification from a subject matter expert]

### Recommended Next Steps
- [Action if the answer needs to go to a customer]
- [Action if further research is needed]
- [Who to consult for verification if needed]
```

Gaps & Unknowns marks the limits of the findings: unconfirmed points and those a subject matter expert may need to verify. Recommended Next Steps gives him the action for a customer-bound answer, the action if more research is required, and whom to consult for verification.